**"Remote Control isn't enabled for this account" doesn't tell me much. Any way to see what exactly Claude Code objected to?**

Run the diagnostic command in your shell:

```bash
claude doctor
```

It shows which individual eligibility check failed. The error itself only says that the Remote Control availability check for your signed-in account came back off. Most often the reason is cached entitlements that went out of date after a plan change, which you refresh by running `claude auth logout` and then `claude auth login`. Update Claude Code as well if your version is old.